Steve Klementowski, Cyera's VP of AI, explained that the company wanted a general-purpose agentic tool so that people could solve their own workflows. He gave three reasons that expanding Claude to the whole company made the most sense: Cyera's technical teams were already heavy Claude users, non-R&D staff had seen the promise of Claude Code and were asking for it, and other tools on the market did not offer much for business users.